**A colleague told me that decks produced with the pitch-deck skill should always come back with a note about LibreOffice. Is that true?**

Your colleague is right. The pitch-deck skill in Anthropic's anthropics/financial-services repository, which fills investment banking PowerPoint templates with source data, makes the note a required action every time Claude delivers output. The wording is fixed:

> "This file was validated using LibreOffice. Please review in Microsoft PowerPoint before distribution, as rendering differences may exist."

The skill requires the statement because it uses LibreOffice for validation and says that LibreOffice does not render PowerPoint files accurately, so a slide that passes there can still show problems in PowerPoint.